Course catalogs at a community college are getting a feature that rewrites syllabus text into short blurbs. The college buys its AI services through Microsoft, so the Java developer has been assembling JSON by hand and posting it to Microsoft's platform, without typed requests or responses.

The Anthropic Java SDK supports Microsoft Foundry through the `com.anthropic:anthropic-java-foundry` dependency. It supplies `FoundryBackend`, the platform-specific `Backend` implementation for Foundry, which is created with `FoundryBackend.fromEnv()` or `FoundryBackend.builder()`. The artifact goes in next to the base `anthropic-java` dependency, at a matching version. In Maven:

```xml
<dependency>
    <groupId>com.anthropic</groupId>
    <artifactId>anthropic-java-foundry</artifactId>
    <version>3.27.0</version>
</dependency>
```

Passing the backend to `.backend()` on `AnthropicOkHttpClient.builder()` yields an `AnthropicClient`:

```java
AnthropicClient client = AnthropicOkHttpClient.builder()
    .backend(FoundryBackend.fromEnv())
    .build();
```